**Confirming that a receiver refuses a credential without a token**

Suppose an agent on a self-hosted Claude Managed Agents server sends an MCP gateway two things: a vault credential in `Authorization` and a signed agent token in `Agent-Identity-Token`. You may want to know whether the gateway turns away a request that has the vault credential alone. That confirmation has to come from the gateway's owner. Running the agent in a session doesn't demonstrate the rejection, and a run of `cma-server check-gateway` doesn't demonstrate it either.